The quality criteria of the claude-md-improver skill (CLAUDE.md Management plugin) name seven red flags to look for in a CLAUDE.md file:

- commands that would fail, through wrong paths or missing dependencies
- references to deleted files or folders
- outdated tech versions
- copy-paste from templates without customization
- generic advice not specific to the project
- "TODO" items never completed
- duplicate information across multiple CLAUDE.md files